When another month of invoices arrives, a freelancer's dashboard needs fresh numbers and new monthly totals while its look and features stay as they were. The way to get that is to attach the new invoice records along with the current dashboard file and ask for the data to be added. Claude then brings its dashboard up to date with the latest records, preserving the same formatting and features.